The `repositories` argument of the Python SDK's Bundle repositories `update` call must hold the complete write access list, since entries left out are removed. Adding a repository to a Claude Tag Bundle therefore means sending the current entries plus the new one. This Claude Tag API request (beta, Claude Enterprise only) keeps `acme-labs/*` and `acme/api`, adds `acme/web`, and leaves the read-only list alone:

```python
client = anthropic.Anthropic()

result = client.beta.organization.claude_tag.bundles.repositories.update(
    "capp_011CZkZjLP1cWxj5EtMmdgbq",
    repositories=["acme-labs/*", "acme/api", "acme/web"],
)
```